In a sales assistant, reps sometimes connect their calendar halfway through a chat. The developer's workaround rebuilds the `tools` array at that moment, which throws away the prompt cache for the whole conversation, because `tools` comes first in the cached prefix.

The Claude Messages API can add an MCP connector server mid-conversation instead (beta; send `inline-tools-2026-09-15` plus one of `mcp-client-2026-09-15` or `mcp-client-2026-11-21`, checking that the platform accepts it). It takes two steps. First, the server's connection details go in `mcp_servers` as usual. Second, this system message is appended to `messages`:

```json
{
  "role": "system",
  "content": [
    {
      "type": "tool_addition",
      "tool": {
        "type": "tool_definition",
        "definition": { "type": "mcp_toolset", "mcp_server_name": "calendar" }
      }
    }
  ]
}
```

From that position onward the calendar server's tools are available to Claude, and `tools` stays exactly as it was sent.